**`tool.check` in Claude Code mods**

`tool.check` is the event at which Claude Code decides whether a tool call is allowed to run. A mod reacts to events through hooks, which are handler functions registered with `on(eventName, handler)`. By registering a hook for `tool.check`, a mod takes part in that decision and can approve or refuse a tool call before the user is asked about it.